`/scaffold-commerce-agent` (commerce-builder plugin, `anthropics/commerce-agents`) handles a language other than Python by having the packages ported module by module with the names kept, and `tools/registry.py` ported in the same order. Test code is ported too:

```
test_prompt.py, test_gates.py            (the role's core/tests/)
commerce-common/tests/test_fencing.py
FakeClient                               (commerce_common/testing.py)
```

The port also decides whether it emits `ui_partial` events, which relate to `parse_partial_json` in `streaming.py`.